**Q: I'm about to accept the Enterprise Frontier Safeguards terms for one Claude Platform organization. That only touches that one org, right?**

It can reach further. Accepting the terms for Enterprise Frontier Safeguards (EFS, in beta) turns on the Compliance API, which then starts recording activity. This happens for the organization you accept for, and also for any other eligible organization linked to your profile in the Verification Portal at portal.anthropic.com.

Timing doesn't fence it off either. An organization that gets linked to your Verification Portal profile after you accept can get the Compliance API too. Look at which organizations are linked to the profile before you click **Accept terms**, and keep this effect in mind when linking more.